# Worked Example: A Video Support Screen with Zoom Contact Center on Android

Suppose a developer is adding a video support screen to an Android app and follows the video pattern from the Contact Center examples in the partner-built Zoom plugin (GitHub repository anthropics/knowledge-work-plugins). The app already holds its video entry ID in a variable named `videoEntryId`.

The developer begins with `ZoomCCInterface.getZoomCCVideoService()` and initializes the result. As with every service in these examples, initialization means passing a `ZoomCCItem` to `service.init(...)`, and that item carries an identifier, an `sdkType` and `serverType = CCServerType.CCServerWWW`. Chat would take `ZoomCCIInterfaceType.CHAT` and scheduled callback would take `ZoomCCIInterfaceType.SCHEDULED_CALLBACK`, but this screen needs `ZoomCCIInterfaceType.VIDEO`.

```kotlin
val service = ZoomCCInterface.getZoomCCVideoService()
service.init(
    ZoomCCItem(
        entryId = videoEntryId,
        sdkType = ZoomCCIInterfaceType.VIDEO,
        serverType = CCServerType.CCServerWWW
    )
)
service.setVideoPreviewOption(VideoPreviewOption.ZmCCVideoPreviewOptionDefault)
service.setAutoJoinWhenVideoCreated(false)
service.setUseBackwardFacingCameraByDefault(false)
service.addListener(object : ZoomCCVideoListener {})
service.fetchUI()
```

Three setters come between `init` and the UI. The preview option is set to `ZmCCVideoPreviewOptionDefault`, and both the auto-join setter and the backward-facing camera setter receive `false`. A `ZoomCCVideoListener` with an empty body is added next, followed by `fetchUI()`. The developer writes no `login()` call here, since that call appears in the plugin's chat pattern and not in its video pattern.

Teardown follows the plugin's cleanup pattern, which overrides `onDestroy()`, calls `releaseZoomCCService` once per identifier used at `init`, and places `super.onDestroy()` last. The full example releases `chatEntryId`, `videoEntryId` and `callbackApiKey`. This screen initialized only the video service, so it releases that one identifier:

```kotlin
override fun onDestroy() {
    ZoomCCInterface.releaseZoomCCService(videoEntryId)
    super.onDestroy()
}
```